**Two details that trip up a Claude thinking audit**

*I'm auditing token usage with thinking enabled on the Claude API. Anything non-obvious I should account for?*

Two things are easy to miss. The first is progress updates. They count toward `usage.output_tokens`, the billed output number, at their full length, yet they are not included in `usage.output_tokens_details.thinking_tokens`, the share of output that went to thinking. If a response has progress updates, `thinking_tokens` won't reflect them. The second is on the prompt side: for as long as thinking is active, the Claude API adds a system prompt of its own that supports thinking, so your text isn't the only prompt in play.